**Looking up the current tags of a single remote session**

*I have one session ID and want its tags right now, without paging through the whole Compliance API list. Also, the response says `claude_project_id` is null, so it's not in a project, right?*

Fetch the transcript from the messages endpoint (Claude Enterprise only) and read `session.tags`:

```bash
curl --fail-with-body -sS \
  "https://api.anthropic.com/v1/compliance/apps/sessions/remote/cse_01WpQrStUvXyZaBcDeFgHjK6/messages" \
  -H "x-api-key: $ANTHROPIC_COMPLIANCE_ACCESS_KEY" \
  -H "anthropic-version: 2026-10-21"
```

Your second conclusion doesn't follow. The transcript response sets `claude_project_id` to `null` every time, whether or not the session is in a project. This matters because a session in a project can show `tags` as `{}`. When you get an empty object, look the session up through the list endpoint, `GET /v1/compliance/apps/sessions/remote`, to find out whether it belongs to a project.